If data retention or data sharing is turned on for any Claude model in a customer's Google Cloud projects, Anthropic should hear about that first. The people to tell are the Anthropic account team or, for customers who have none, the Anthropic sales team. That same contact is how a customer asks for access and the setup guide for Enterprise Frontier Safeguards (EFS), in beta on Google Cloud's Agent Platform.